**Where built-in browser sign-ins are stored**

A user who signs in to a website in the built-in browser of Claude Desktop on third-party (3P) creates sign-in data that stays on the device, in browser storage belonging to the app. The user's other browsers don't share that storage. In tasks, the sign-ins and cookies persist until the user removes them, which is done by opening the **Browser** pane's menu and clicking **Clear browsing data**.